Sofia, a QA engineer, opens her laptop after a weekend and wants to see how far Claude Code got with test generation on a remote VM. She wonders whether she has to log in from a terminal or describe the job again from scratch.

Her task ran in a Claude Desktop SSH session, which runs Claude Code on the remote machine. To continue, she opens that same SSH session in Claude Desktop. What comes next depends on what it shows:

* If the task stopped before it finished, for example with `Claude Code on <host> stopped when its sign-in ended`, she selects **Try again** or sends a message.
* If the session shows `Claude can’t edit files`, she starts a new session.

In the first message, `<host>` stands for her remote machine. A task with a Claude account waits or stops when Desktop's sign-in on that machine expires.